`BetaMessageBatch` and `BetaMessageBatchIndividualResponse` are the result classes of the beta Message Batches path in the Claude Java SDK, `client.beta().messages().batches()`, which serves batches of Messages API requests that need a beta feature. `BetaMessageBatch` takes the place of `MessageBatch`, the object for a whole batch. `BetaMessageBatchIndividualResponse` takes the place of `MessageBatchIndividualResponse`, the object for one request's result.

| `client.messages().batches()` | `client.beta().messages().batches()` |
|---|---|
| `MessageBatch` | `BetaMessageBatch` |
| `MessageBatchIndividualResponse` | `BetaMessageBatchIndividualResponse` |